Friday afternoon finds Aiko clearing out finished background sessions in Claude Code. One session's branch was renamed along the way, and another holds commits she has not pushed yet. She hesitates before deleting anything.

The key she needs is Ctrl+X in agent view, where background sessions appear as rows. A session can have a git worktree, a separate working directory of the repository. Claude Code 2.1.208 changed the behavior in four ways:

- Ctrl+X deletes worktrees whose branch was renamed.
- It never destroys unpushed commits.
- When a worktree is kept, the session row stays as well.
- Reused worktree names reset to the current base.

On 2.1.208 or later, Aiko can press Ctrl+X on the renamed-branch session to remove its worktree. Her unpushed commits in the other session survive, and if its worktree is kept, she still sees its row.